Photographers submit questions about lighting setups to a coaching app built on `claude-opus-5-5`. The developer wants a second model involved only when the first one declines, plus a log line naming whichever model finally answered.

Recovery with fallback credit (Claude Platform beta, header `fallback-credit-2026-07-01`, which bills a token-carrying retry on another model at cache read prices) starts from a check of `stop_details`. Any response that is not a refusal stays as it is. Anthropic's Python example retries a `claude-opus-5-5` refusal on `claude-opus-4-8`; its outline is:

```python
response = client.beta.messages.create(
    model="claude-opus-5-5",
    max_tokens=1024,
    cache_control={"type": "ephemeral"},
    messages=messages,
    betas=["fallback-credit-2026-07-01"],
)
details = response.stop_details
if details and details.type == "refusal":
    ...  # retry on "claude-opus-4-8" and reassign response
print(response.model)
```

Because a successful retry replaces `response`, `response.model` identifies the model behind the final response.